**Which security setting changes reach a linked organization's Compliance API feed, and is it always a copy?**

Four types are copied in the Activity Feed: `org_sso_toggled`, `org_domain_sso_enforcement_updated`, `org_connector_domain_guard_updated`, and `org_compliance_api_settings_updated`. Each one goes to every linked organization that the setting applies to, and no other setting change is copied. It isn't always a copy, though. When someone makes the change from one organization's settings page, that organization holds the original activity in place of a copy. A copy carries its own `id` and names its destination in `organization_id`. Keys restricted to one organization read copies, parent-organization keys never do, and activities from before December 2026 have none.